An exception for `804820989669` alone may not cover everything when you edit a resource control policy (RCP) for Enterprise Frontier Safeguards customer-owned storage on Amazon S3 (beta). Check two conditions: whether the statement denies AWS KMS actions to outside principals, and whether a Claude Platform workspace also uses a customer-managed encryption key in AWS KMS. When both hold, a second Anthropic account must be exempted, because Anthropic's calls to that workspace key come from `915198916910`.